**Q: In the Windows Zoom Video SDK, I assume the share helper is also how I display somebody else's screen share. Correct?**

No. The share helper, `IZoomVideoSDKShareHelper` from `sdk->getShareHelper()`, handles your own share: `startShareScreen(monitorId)` begins it and `stopShare()` ends it. To view a remote user's share, use the `IZoomVideoSDKShareAction*` that the SDK passes to your delegate's `onUserShareStatusChanged` callback, and subscribe on that object. The video-sdk skill of the partner-built Zoom plugin in Anthropic's knowledge-work-plugins repository shows both sides:

```cpp
IZoomVideoSDKShareHelper* shareHelper = sdk->getShareHelper();
shareHelper->startShareScreen(monitorId);
shareHelper->stopShare();

void onUserShareStatusChanged(..., IZoomVideoSDKShareAction* shareAction) override {
    shareAction->subscribeWithView(hwnd, aspect);
}
```